A developer works with Claude both in the desktop app and at the command line. She moved to a new laptop using the app's zip file and found her app conversations, but none of her command-line history or its configuration.

An export from Claude Desktop on third-party (3P) has a boundary here. It moves Code sessions from the desktop app, provided she copies and trusts their folders before importing. It doesn't move Claude Code sessions that she started in a terminal, and it doesn't move Claude Code's own settings and plugins.

The other way to move is a copy by an administrator, available on devices configured through MDM or the Enterprise Admin Console. Its list of items to copy to the same paths includes `~/.claude/` and `~/.claude.json`, and it needs the same OS user name and home-directory path on both devices.